The Claude for Legal `privacy-legal` plugin names four roles it is meant for. Privacy counsel use it for data processing agreement (DPA) review, privacy impact assessment (PIA) sign-off and regulatory gap analysis. Privacy program managers use it for handling data subject access requests (DSARs), PIA intake and vendor privacy review. Product counsel use it to generate PIAs for launches. Support or CS staff use it for first-line DSAR response, with escalation.